Samir has a board game to finish: rules text, card art and a box design. His current approach is to throw random pieces of it at an AI assistant and see what sticks, which has produced clutter and no plan.

Claude Academy's course "AI Fluency for creative work" teaches Delegation, one of the four competencies in the AI Fluency Framework, as something to apply to a real project. It has three parts: Problem Awareness, Platform Awareness and Task Delegation. Applying all three to an actual project is one of the stated outcomes of the course. Samir could bring his board game as that project and work through each part. The course pairs Delegation with Diligence in its outer loop, which also covers when not to delegate.